**Which model IDs support thinking on Claude Platform? Is it just the Opus line?**

It goes well beyond Opus. Thinking, Claude's reasoning step before an answer, is supported on twenty models across five families:

- **Fable:** `claude-fable-5-2`, `claude-fable-5-1`, `claude-fable-5`
- **Mythos:** `claude-mythos-5-2`, `claude-mythos-5-1`, `claude-mythos-5`, `claude-mythos-preview`
- **Opus:** `claude-opus-5-6`, `claude-opus-5-5`, `claude-opus-5`, `claude-opus-4-8`, `claude-opus-4-7`, `claude-opus-4-6`, `claude-opus-4-5-20251101`
- **Sonnet:** `claude-sonnet-5-6`, `claude-sonnet-5-5`, `claude-sonnet-5`, `claude-sonnet-4-6`
- **Haiku:** `claude-haiku-5-5`, `claude-haiku-4-5-20251001`

Two of these IDs carry a date suffix, `claude-opus-4-5-20251101` and `claude-haiku-4-5-20251001`. The other eighteen have none. Seven of the supported models are Opus, and the remaining thirteen belong to the Fable, Mythos, Sonnet, and Haiku families.